Whenever an experiment ends, the engineers behind a ski-resort booking assistant switch off the address that Anthropic was notifying and leave it in place "just in case." A year of this has produced a long list of dormant entries, and someone asks whether the list can keep growing.

It can't. Those addresses are organization webhook endpoints, a beta feature of the Claude API (beta header `webhooks-2026-10-07`), and an organization can have up to 32 of them. An endpoint whose `state` is `disabled` still counts, so 12 enabled and 20 disabled endpoints already reach the limit.

To stay under 32, delete the leftovers with the Admin API under `/v1/organizations/webhooks`. An Admin API key can delete endpoints. With an `org:admin` token, a personal key or a service account key, the account needs the `admin` organization role, and an `org:admin` token scoped to a non-default workspace can't do it.